**Remote control in Claude Science**

Remote control is the recommended method for connecting a server, lab machine, or cluster to Claude Science. You run a single command on the machine, and it connects over HTTPS. Code that Claude runs there stays in a sandbox, a restricted environment that limits which files and sites the code can reach. The other connection method is SSH, which runs shell commands without a sandbox.